**Q: We renamed some tools on our connector's server, and Claude Desktop now refuses calls to them. Fix?**

If the renamed tools arrived with a reconnect, start a new session. In third-party (3P) deployments, Claude Desktop v18.19841.1 (2026-12-01) changed connector calls so that the app refuses a call to any tool that the connector's server didn't list when it last connected.

The remedy depends on what the reconnect brought:

- **Renamed tools:** start a new session.
- **Fewer tools:** wait until the server or gateway lists them all again, then quit and reopen Claude.